A clinician clicks a button in a test electronic health record (EHR), Jonas's app opens, and Jonas has to decide what his code does next. The SMART on FHIR EHR launch flow covers this, as described in smart-auth.md in the fhir-developer skill of Anthropic's Claude for Healthcare plugin. The EHR redirects to the app with `iss` and `launch` parameters. The app fetches `/.well-known/smart-configuration` from the FHIR server to discover the authorization endpoints, then redirects:

```
GET https://auth.hospital.org/authorize?
  response_type=code&
  client_id=my-app&
  redirect_uri=https://app.example.com/callback&
  scope=launch patient/Patient.rs patient/Observation.rs&
  state=xyz789&
  aud=https://fhir.hospital.org&
  launch=abc123
```

Here `aud` is the FHIR server URL, and `launch` repeats the value that the EHR sent. The user then authenticates and authorizes.